**`openssl rand` in the self-hosted Claude Managed Agents setup**

`openssl rand` produces three of the values in the `.env` file of the self-hosted Claude Managed Agents Compose stack, in two formats. The database password and the server API key use `-hex 32`. The key that encrypts the server's stored secrets uses `-base64 32`.

```bash
CMA_PG_PASSWORD=$(openssl rand -hex 32)
CMA_SERVER__API_KEY=$(openssl rand -hex 32)
CMA_STORE__CREDENTIALS_ENCRYPTION_KEY=$(openssl rand -base64 32)
```

The Claude API key is not generated. Open `.env` in an editor and replace the `sk-ant-...` placeholder in `ANTHROPIC_API_KEY=sk-ant-...` with your own key.